**What happens on the first Claude call with `.appAttest`**

*Curious what goes over the wire when a fresh install first talks to Claude. And do I need a timer to refresh the token?*

Three steps run the first time your app uses Claude on a device. The app asks Anthropic for a challenge, attests the device through Apple's `DCAppAttestService`, and trades the verified attestation for an access token.

Claude for Foundation Models, the beta Swift package for the OS 27 Foundation Models framework, performs all of it automatically. It also requests new tokens as old ones expire, so skip the timer. You write no attestation code; supplying the client ID is your part in Swift:

```swift
ClaudeLanguageModel(name: .sonnet5, auth: .appAttest(clientID: "clid_..."))
```

The flow works only on a physical device with a Secure Enclave.